After a reorganization, an IT administrator at a hotel group needs to update his diagram of which brands' Claude organizations sit under the group's top-level one, and to see where group-wide admin rights changed. So far he has been collecting answers by email.

The Claude Compliance API activity feed logs these parent-organization changes. `parent_organization_child_attached` means an organization was attached to a parent, and `parent_organization_child_detached` means it was detached. A parent-organization admin role granted or changed for a user appears as `parent_organization_member_updated`, and its removal as `parent_organization_member_removed`. Settings changes appear as `parent_organization_settings_updated`.

```http
GET /v1/compliance/activities?activity_types[]=parent_organization_child_attached
```

The endpoint lists activities for the authenticated tenant, which is the caller's parent organization when one exists.